Last quarter Hiro's team retired an old reporting bot by archiving its service account. Now Hiro, a site reliability engineer tidying up records, asks the API where that bot had access and receives nothing at all.

An empty result is normal here. The Claude API's List Workspaces For Service Account endpoint, `GET /v1/organizations/service_accounts/{service_account_id}/workspaces`, returns memberships only while the service account is active. For an archived service account, a request without a `page` cursor returns an empty list.

A request with a leftover cursor behaves differently: archiving the service account makes a `page` cursor stop matching, and a cursor that matches no active membership returns a 400 invalid-request error. To record a service account's workspaces with this endpoint, Hiro has to call it while the account is still active. The call needs an `org:admin` OAuth access token, not an Admin API key.